**Azure Key Vault: CMEK verification failures**

Azure Key Vault can hold a customer-managed encryption key (CMEK) for Claude, and verification there fails for four causes:

- The organization tag is wrong. The key's current version needs it.
- The key type is unsupported, or it is an AES key shorter than 256 bits. Create a key of a supported type and add that one instead.
- A new role assignment isn't yet in effect. Wait a few minutes and try again.
- The vault's network rules block Anthropic. Check them against the vault settings Anthropic needs.